**Which imports start a TypeScript MCP server file?**

*Q: I assumed the server class and the STDIO helper both come from one import path, and that zod is just `"zod"`. Is that how the MCP quickstart does it in TypeScript?*

Not quite. With the TypeScript SDK for the Model Context Protocol (MCP), version 2.0.0 or higher, the weather server quickstart opens `src/index.ts` with three separate imports:

```typescript
import { McpServer } from "@modelcontextprotocol/server";
import { serveStdio } from "@modelcontextprotocol/server/stdio";
import * as z from "zod/v4";
```

`McpServer` comes from the package root, `@modelcontextprotocol/server`. `serveStdio` comes from the subpath `@modelcontextprotocol/server/stdio`. Zod is imported as the namespace `z` from `zod/v4`. Two packages cover all three lines, and `npm install @modelcontextprotocol/server zod` installs them.